**A "document is gone" message that stopped appearing**

Kofi's research assistant reads papers from a library's Model Context Protocol (MCP) server. When a paper was missing, his client used to show a friendly notice. After the library upgraded its server, users started seeing a raw error instead. His handler looks for one number only: `-32002`.

The cause is a change in the 2026-07-28 revision of the MCP specification. It changed the resource-not-found error code from `-32002` to `-32602`, which is the Invalid Params code, in order to align with the JSON-RPC specification (SEP-2164).

A server that follows the 2026-07-28 revision therefore reports a missing resource with `-32602`. Kofi updates his handler to recognize that code when he talks to such servers. Server authors moving to this revision make the matching edit and return `-32602` where they previously returned `-32002`.